"Confirm Required Credentials" is step two of the Meeting SDK React Native runbook in the Zoom plugin for Claude. It lists three items for a Zoom Meeting SDK integration in React Native: the Meeting SDK app credentials (Client ID and Secret), a Meeting SDK signature/JWT generated on the backend, and the meeting identifiers, namely `meetingNumber` and the password. For host start flows, a ZAK is also listed, when needed.